`STS AssumeRoleWithWebIdentity failed` is one of the raw error patterns that can appear in a Claude for Office add-in error paste, the text copied from the connect-failed screen. According to the `debug` command of Anthropic's claude-for-msft-365-install plugin, it indicates that the AWS IAM OIDC provider is misconfigured or that the role trust policy is wrong. The same command explains `HTTP 401/403` from a gateway as a bad token or the gateway rejecting the key.